**Local storage in the Claude Science desktop app**

The Claude Science desktop app keeps conversation history, files, artifacts, and memory on the member's computer, and Anthropic doesn't host them. Out of this material, only what the app sends to Claude reaches Anthropic. In an organization that uses customer-managed encryption keys (CMEK), the organization's key covers that content once Anthropic stores it. The app closed on December 16, 2026 (January 8, 2027 for Enterprise), and saved work doesn't move to Claude automatically.